`app:deeplink:write` and `app:deeplink:write:admin` are two of Zoom's classic OAuth scopes, and together they make up the category called Special. The scope reference in the Zoom plugin of Anthropic's knowledge-work-plugins repository gives them an identical description, "Generate an app deeplink", and attaches one API to each. That API carries the same name as the description: "Generate an app deeplink".